**`is_error` on closed calls in Claude Managed Agents**

The `is_error` field, set to `true` on a result event, is how the server closes a call in a Claude Managed Agents session (beta) with async tools, where the agent calls its tools from scripts. Java and PHP spell the field `isError`, and C# and Go spell it `IsError`. The event that carries it depends on the kind of call:

| Call | Result event |
| --- | --- |
| The agent's custom tool | `user.custom_tool_result` |
| MCP tool | `agent.mcp_tool_result` |
| Built-in tool | `agent.tool_result` |